A laundromat chain's maintenance agent asks the chain's server for machine status. The handler answers only when the session announces that it is stuck, and lately some requests sit for minutes while the agent works on other things.

That announcement in Claude Managed Agents (beta) is a `session.status_idle` event with `stop_reason.type` of `requires_action`. It fires when a tool call is still waiting and the session has nothing else to do, and `stop_reason.event_ids` lists the waiting calls.

In a session with async tools, the agent can continue while a call waits for your answer, so the idle event may come much later or never. Answer each call when its own event arrives. Check `evaluated_permission`, send a `user.tool_confirmation` if it is `ask`, and once a custom tool call is allowed, run it and send a `user.custom_tool_result`.